`input_tokens` is a partial count whenever a Claude API request uses cached content: it covers the tokens after the last cache breakpoint and nothing before it. With a 200k-token cached document and a 50-token user question, the value is `input_tokens: 50`, although 200,050 tokens of input were sent in total. The complete figure comes from adding three fields:

```text
total_input_tokens = cache_read_input_tokens + cache_creation_input_tokens + input_tokens
```